Whether a request to start a Claude Code routine specifies API version `2023-06-01`, `2026-10-21`, or any other version from `2023-06-01` onward, the behavior is identical. The version still has to be sent, though, in the `anthropic-version` header, one of two mandatory headers alongside `Authorization`. A call without a body can omit `Content-Type`, while a call with one sets it to `application/json`. These rules apply to Claude Code's experimental routine fire endpoint, `POST https://api.anthropic.com/v1/claude_code/routines/{routine_id}/fire`.